**Q: Tool calls in Claude Desktop on 3P fail on Windows with `blocking because Git Bash wasn't found`. A colleague said to just add `"shell": "powershell"` or `"onFailure": "continue"` to the hook. Good idea?**

No. The error appears on Windows devices without Git for Windows, where a `PreToolUse` or `PermissionRequest` hook written for Bash can block every tool call that it matches. Adding only one of those two settings doesn't fix it: the tool calls can stay blocked, or they go ahead without the hook's check.

Pick a full fix instead, whether the hook is in a plugin or in Claude Code managed settings. Install Git for Windows in `C:\Program Files\Git` to keep the Bash hook, rewrite the hook in exec form with `command` and `args`, or convert it fully to a PowerShell hook with `"shell": "powershell"` and `"onFailure": "block"`.